The cold-start-interview skill of the law-student plugin, in Anthropic's claude-for-legal repository, separates two states for an MCP connector. One that is listed in `.mcp.json` is *available*; one that actually responds is *connected*. The skill warns that "confusing them destroys trust." Claude is told to test a connection where possible by calling a simple MCP tool, such as a list or search, and to report ✓ only on a successful response. Configuration alone never justifies a ✓.